Prepaid usage credits are the upfront balance that most Claude Console organizations use to pay for the Claude API and the playground. Access depends on that balance. An organization on prepaid billing that runs out of credits can no longer call the Claude API or use the playground, and this lasts until it adds more credits. A user with an Admin or Billing role can buy them on the Console Billing page.